**Formatting the listing for a memory directory view**

*Claude called the memory tool with `view` on `/memories`. I was about to return a JSON array of filenames. Is that the usual format?*

Anthropic's example for the Claude API memory tool returns a text string instead. It opens with a header line, "Here're the files and directories up to 2 levels deep in /memories, excluding hidden items and node_modules:". After that comes one line per entry, made of a size, a tab, and the path:

```json
{
  "type": "tool_result",
  "tool_use_id": "toolu_01C4D5E6F7G8H9I0J1K2L3M4",
  "content": "Here're the files and directories up to 2 levels deep in /memories, excluding hidden items and node_modules:\n4.0K\t/memories\n1.5K\t/memories/customer_service_guidelines.xml\n2.0K\t/memories/refund_policies.xml"
}
```

In this example, `/memories` itself appears as the first entry, followed by the two files.